Last year a wedding-planning company added a seating-chart skill for its whole staff in claude.ai. A developer now packages an improved skill with the same name inside a plugin, and the upload is rejected with `409`.

The Plugins API for Claude Enterprise organizations returns `skill_name_taken` here. It applies when the plugin is in the library marketplace, which the organization's first upload creates, and one of its skills has the name of an organization skill. The error's `details.skill_name` gives the clashing name.

Renaming the plugin does not help, because the conflict is between skills. The developer has two ways out. One is to retry with an upload or a version containing no skill of that name, for example after renaming the skill. The other, suitable if the plugin is meant to replace the older skill, is to remove the organization skill in claude.ai.